An on-call engineer at a recruiting firm finds the interview-transcription bot stuck: it sent its greeting to Zoom, heard nothing back and kept waiting. She needs each attempt to end somehow.

In the Zoom plugin's RTMS (Real-Time Media Streams) bot example, `connectSignalingSocket` starts a timer when it creates the signaling WebSocket. If no handshake response arrives within `config.connection_timeout_ms`, it closes the socket and rejects with "Signaling connection timeout". The `error` and `close` events also clear the timer and reject, and `close` reports the code and reason. Each rejection lets the retry loop log the failure and move on.

```javascript
const timeoutId = setTimeout(() => {
    ws.close();
    reject(new Error('Signaling connection timeout'));
}, config.connection_timeout_ms);

ws.on('error', (error) => {
    clearTimeout(timeoutId);
    reject(error);
});

ws.on('close', (code, reason) => {
    clearTimeout(timeoutId);
    reject(new Error(`Connection closed: ${code} ${reason}`));
});
```